A full investment proposal for a new prospect, with its proposed allocation, expected outcomes, fees and transition plan, is the work of the firm's analysts in the workflow set out by Claude for Financial Advisors, a plugin from Anthropic. They build it from a detailed handoff prepared earlier. That handoff comes from the prospect-intake skill, which handles intake only and leaves proposal writing, allocation recommendations and fee quotes out of its own outputs.